**Q: Got my token from `claude setup-token`. What's the syntax to set it? Our team mixes Mac and Windows.**

Claude Code reads this one-year OAuth token from the `CLAUDE_CODE_OAUTH_TOKEN` environment variable, and the command differs by shell. Replace `your-token` with the value printed in your terminal.

macOS, Linux and WSL:

```bash
export CLAUDE_CODE_OAUTH_TOKEN=your-token
```

Windows PowerShell:

```powershell
$env:CLAUDE_CODE_OAUTH_TOKEN = "your-token"
```

Windows CMD:

```batch
set CLAUDE_CODE_OAUTH_TOKEN=your-token
```

Set it in whichever environment needs to authenticate, since `claude setup-token` doesn't store the token for you.